After an interactive sign-in, Claude's `ant` CLI sees only the resources of a single workspace, because its token is scoped to that workspace. The choice happens the first time you sign in under a profile, the CLI's stored record of a sign-in. In the browser, members of several Claude Console organizations select the organization first, and then the workspace is selected. To name the workspace on the command line and bypass its picker, run `ant auth login --workspace-id wrkspc_01...` with your workspace's ID.